# Briefing: who can reach the assistant through the Claude Code iMessage plugin

**Background.** The iMessage plugin for Claude Code reads the user's personal Messages database, `chat.db`. For that reason its default access policy is `allowlist`, under which other senders get through only after they have been added.

**Unlisted senders.** A text from someone who is not on the allowlist is dropped silently, and the sender receives no auto-reply. Senders are identified by handle, meaning a phone number or an Apple ID email address. This command adds one:

```
/imessage:access allow +15551234567
```

**The self-chat exception and SMS.** Messages that users send to themselves always bypass the gate, and this shapes how the plugin treats SMS. The `IMESSAGE_ALLOW_SMS` variable, `false` by default, makes the plugin accept inbound SMS/RCS as well as iMessage. It is off because SMS sender IDs are spoofable: a forged SMS from the user's own number would otherwise bypass access control. The plugin's README advises enabling it only if you understand the risk.

**Fixing the configuration.** Setting `IMESSAGE_ACCESS_MODE` to `static` turns off runtime pairing, and the plugin then reads `access.json` only. That file and the pairing state live in `~/.claude/channels/imessage` unless `IMESSAGE_STATE_DIR` overrides the location.

**The allowlist and history.** The list also appears in the `chat_messages` tool, which the assistant uses to fetch recent history from `chat.db`. Called without `chat_guid`, it shows every allowlisted chat at once, and called with one, it drills into that chat. The default is 100 messages per chat.